If your Rust application should stop waiting for the Claude API sooner than the default of 10 minutes, decide whether the new limit is for one call or for all of them. The beta Anthropic Rust SDK supports either choice:

```rust
// One call, 20 seconds:
let message = client.messages().create(params).timeout(Duration::from_secs(20)).await?;
// Every request from this client, one minute:
let client = ClientBuilder::from_env().timeout(Duration::from_mins(1)).build()?;
```

Both forms pass a `Duration` to a method with the same name, `timeout()`.